A newly opened matter that has no legal hold leads to a prompt to issue one in the claude-for-legal litigation-legal plugin. As the `legal-hold` skill describes it, the trigger is `legal_hold.issued == false` in the matter's log row. Under that condition the user is offered `/legal-hold --issue`, the mode that drafts the hold notice, and the offer is made as the closing step of `/matter-intake`.